**`computer_toolset_20260801` as a replacement**

`computer_toolset_20260801` is the computer use toolset in the Claude API. On a model that supports it, it replaces `computer_20251124` or `computer_20250124` when a request fails with a 400 error for an unsupported computer use tool version. Swapping the identifier is only the first step, because the migration from `computer_20251124` involves other changes too. A second route is to send the earlier tool version listed for your model and platform, provided one exists.